A long edge of up to 2576 pixels and a total of up to 3.75 megapixels mark the larger of the two image budgets in Anthropic's "Best practices for computer and browser use with Claude" (May 13, 2026). Screenshots that pass either figure still get internally downscaled by the API. This budget exceeds what the Claude 4.6 family (Opus 4.6, Sonnet 4.6, Haiku 4.5) accepts, and it belongs to Claude Opus 4.7.